**`CLAUDE.md` and `-p`: customizing Claude in GitLab CI/CD**

`CLAUDE.md` and custom prompts passed with `-p` are the two primary ways to guide Claude in the Claude Code GitLab CI/CD integration (beta). `CLAUDE.md` is a file at the repository root that holds coding standards, security requirements and project conventions, and Claude reads it during runs. A custom prompt holds the instructions for one particular task and is written in the job:

```bash
claude -p "Review this MR"
```